A consumer protection clinic director, short on time, grows impatient when Claude pauses during setup to question a statute number he just gave. He asks a colleague why a one-time questionnaire would bother double-checking him.

His colleague points to the reasoning in the `cold-start-interview` skill of the `legal-clinic` plugin, from Anthropic's claude-for-legal repository. The interview writes CLAUDE.md, the plain-text clinic configuration that every other skill reads and that students' `/ramp` onboarding reads too. The skill puts it this way: "A wrong fact written into CLAUDE.md propagates into every future output; catching it here is one of the highest-leverage moments in the product."

A mistaken statute number in that file would therefore carry into the work of commands such as `/draft` and `/client-letter`. For that reason Claude is told to check stated legal facts it can check before they reach the file.